**Briefing: how Cowork plugins refer to external tools**

A Cowork plugin can describe its workflows without naming a product. The create-cowork-plugin skill in Anthropic's knowledge-work-plugins repository does this with `~~category` placeholders, each standing for whatever tool the user connects in that category. Skills and agents then read like this:

```markdown
Check ~~project tracker for open tickets assigned to the user.
Post a summary to ~~chat in the team channel.
```

Here `~~project tracker` might mean Asana, Linear, Jira or any other project tracker with an MCP server. The placeholders are swapped for specific tool names during customization, which the cowork-plugin-customizer skill handles.

When a plugin references external tools by category rather than by product, it gets a `CONNECTORS.md` file at its root. The template explains the placeholder convention, calls plugins tool-agnostic and supplies this table:

```markdown
| Category | Placeholder | Included servers | Other options |
| --- | --- | --- | --- |
| Chat | `~~chat` | Slack | Microsoft Teams, Discord |
| Project tracker | `~~project tracker` | Linear | Asana, Jira, Monday |
```

Actual servers are identified in the plugin's MCP config. Some MCP directory entries carry no `url` because their endpoint is dynamic, and for those the name does the identifying: a config server name that matches the directory entry name is treated the same as a URL match.

The README points readers to this arrangement. Every plugin should have one, with five parts: Overview, Components, Setup, Usage and Customization. Customization mentions `CONNECTORS.md` if the file exists, and Setup covers required environment variables or configuration.